**Q: New here. If Claude won't answer something, should I just fire the identical request at the same model again?**

The recommended move is different. When Claude declines to respond, the Messages API returns a successful response whose `stop_reason` is `"refusal"`. Read the response's `stop_details` field, then retry the request on a fallback model, meaning another model that you switch to. In the Python SDK, the check looks like this:

```python
if response.stop_reason == "refusal":
    print(response.stop_details)
    # Retry the request on a fallback model
```

Since `stop_reason` comes with successful responses, a refusal reported this way won't look like a failed request. If the request has Resumable Messages enabled (a beta feature that lets one turn span several requests), follow the Resumable Messages steps for `refusal` instead.